Rahul coaches a school cricket team in Pune and has promised the players a meal after Saturday's match. He needs to see what is on sale now, adjust the food to the players' tastes, check for a deal and get the order placed. He asks whether one tool inside Claude covers all four steps.

According to its listing in the Claude marketplace, the Domino's India plugin does. The listing says users can browse the latest menu, customise their meal how they like it, unlock offers and order. The plugin's tools include `browse-menu`, `get-applicable-promos` and `place-order`.

Rahul has two conditions to keep in mind. The plugin works in India only. Menu browsing may work without sign-in, but transactional tools require an OTP-authenticated session, so he has to sign in before he places the team's order.